**Q: Got "where it leads on disk could not be determined" from Claude Code. Never saw that one before. Meaning?**

The full reason is `where it leads on disk could not be determined (a link on the way could not be examined, or the links do not resolve)`. Claude Code tried to follow the file path to its final location on disk and couldn't, so it refused the operation. One example is a set of symlinks on the path that form a loop. You may not have met it because this refusal didn't appear before v2.1.280. It goes to Claude as the tool result, and the refused operation doesn't run.